Luis set up an overnight job that fetches data from his company's pricing service. The run's log shows `ENOTFOUND` for that host, although the address works from his laptop.

The job is a Claude Code cloud scheduled task (research preview) that uses the **Default** cloud environment, which sets the network policy for its runs. **Default** uses **Limited** network access with **Allow package managers** checked, so its runs reach the default allowlist. A request to a blocked host fails with an error such as a `403` or `ENOTFOUND`, which matches what Luis sees.

To fix it on one of his own environments, Luis adds the pricing service's domain under **Allowed domains** in the **Edit cloud environment** dialog. If his organization has the unified HIPAA configuration applied, the default allowlist and those steps don't apply, and a separate network access procedure covers that configuration.